**Ending, renewing and starting an MCP webhook subscription**

There are two ways to stop webhook events under the Model Context Protocol Events extension (SEP-3415, Final, created 2026-10-05). A client can let the granted lifetime run out by not renewing, or tear the subscription down explicitly with `events/unsubscribe`, passing `name`, `arguments` and `delivery: {url}`. While the subscription lasts, the endpoint receives POSTs signed per Standard Webhooks, containing `eventId`, `name`, `timestamp`, `data` and `cursor`, and replies 200 OK. Both the initial registration and each renewal ahead of the `refreshBefore` deadline use one method, `events/subscribe`.